In a library, `httpx2.alias_httpx()` is off limits. The function makes `import httpx` and `import httpcore` resolve to `httpx2` and `httpcore2` across the whole process, and it must never be placed on a library's import path on behalf of that library's users. A library upgrading to the `anthropic` Python SDK 1.x, which is built on the `httpx2` fork, edits its imports. Where a module uses `httpx` only for the SDK, one line does it:

```python
import httpx2 as httpx
```